**Per-user or org-wide: choosing a query shape for List chats**

The Claude API's compliance endpoint `GET /v1/compliance/apps/chats` works in two modes, and one parameter selects between them. Passing `user_ids[]` limits results to chats created by those users. Omitting it makes the query org-wide.

**You want the chats that particular people created.** Send their IDs in `user_ids[]`, up to 10 in one request. The IDs come from `GET /v1/compliance/organizations/{org_uuid}/users`. Keep `order_by` at its default of `created_at`, and either narrow the period with `created_at.*` filters or send no time filter.

**You want chats from particular projects.** The per-user mode is the only option, because `project_ids[]` requires `user_ids[]` and is unsupported in org-wide queries. Look up the IDs with `GET /v1/compliance/apps/projects`. A project whose `is_coordinated` field is true contains no chats, so including its ID adds nothing to the results.

**You want chats ordered by last update.** Go org-wide. The sort key `order_by=updated_at` is available only when `user_ids[]` is absent, and a request carrying both is rejected.

**You want chats ordered by creation time.** Either mode works, since `created_at` is the default sort key.

| Capability | With `user_ids[]` | Without `user_ids[]` |
|---|---|---|
| `order_by=created_at` (default) | Supported | Supported |
| `order_by=updated_at` | Rejected | Supported |
| `project_ids[]` | Supported | Not supported |

These rules mean that a single request cannot both filter by project and sort by update time. The project filter needs `user_ids[]`, and the update-time sort needs it omitted.